Creating a Zoom meeting from code starts with a JSON description of it: a `topic`, a numeric `type`, and a `settings` object nested inside the body, along with any other fields that the kind of meeting uses. The Zoom plugin's rest-api skill, found in anthropics/knowledge-work-plugins, sends that description with the POST method to `https://api.zoom.us/v2/users/me/meetings`, as its Node.js `createMeeting` function shows:

```javascript
const response = await fetch('https://api.zoom.us/v2/users/me/meetings', {
  method: 'POST',
  headers: {
    'Authorization': `Bearer ${accessToken}`,
    'Content-Type': 'application/json'
  },
  body: JSON.stringify(meetingData)
});
```